Before kicking off six parallel refactors, Mateo starts preparing a separate checkout of his repository for each one. He does this for local Claude Code sessions so each has its own files to edit, and he assumes the same preparation is needed now that the tasks will run in the cloud.

The local mechanism is a worktree, which gives each local Claude Code session its own working copy of a repository. Mateo's six refactors, though, are going to a Claude Code project, the public-beta feature where Claude runs each task as a thread. Cloud threads don't need worktrees: each one clones its repositories into its own cloud sandbox and works on its own branch. He can skip the preparation, paste the six tasks into the project conversation, and keep worktrees for the sessions he runs locally.